An operations analyst at an architecture firm keeps a hand-typed spreadsheet of plugin names, version numbers and change notes, and it goes stale quickly. The Get Plugin Version endpoint of the Claude Plugins API, available to Claude Enterprise organizations only, can supply those columns. A call to `GET /v1/organizations/plugins/{plugin_id}/versions/{version}` returns a `BetaPluginVersion` object. An excerpt of a sample 200 response:

```json
{
  "id": "pluginver_01KaZmQpRsTuVwXyZ2b4c6d8",
  "plugin_id": "plugin_01JyHfbRkZvD1gW7oTqXc3Ne",
  "display_name": "Code Review Helper",
  "description": "Reviews pull requests against your team's conventions.",
  "manifest_version": "1.2.0",
  "release_notes": "Adds a review checklist for database migrations.",
  "reach": "contained",
  "created_at": "2026-03-14T09:26:53.589793Z",
  "type": "plugin_version"
}
```

The full sample also includes `components`, `content_scan` and `created_by`. For the spreadsheet, the analyst maps `display_name`, `manifest_version` and `release_notes` to the three existing columns.